A logistics firm has six regional teams, and each wants its own front door through which Claude in Slack can reach that region's systems. Bashir, the architect, already has two addresses set up for the company's sign-in servers and is sketching the rollout.

These front doors are gateways in Claude Tag's Federated agent access, and the number of addresses is capped. An organization can have 5 registered addresses, counting gateways and authorization-server audience addresses together. The two kinds share one pool, and the limit applies per organization.

Bashir's two authorization-server audience addresses leave room for three gateways, not six. His design has to fit the regions behind at most three gateway addresses unless it uses fewer audience addresses. Each gateway address is an HTTPS host name only, so he can't tell regions apart by registering different paths.